A support engineer gets a ticket that quotes a Slack workspace identifier, `T0123ABCD`, and asks whether Claude Tag is set up there. His script downloads every workspace and searches the results for a match.

The Claude API's beta List Slack Workspaces endpoint can do that lookup directly through the `slack_workspace_id` query parameter:

```bash
curl "https://api.anthropic.com/v1/organizations/claude_tag/slack_workspaces?slack_workspace_id=T0123ABCD" \
    -H 'anthropic-version: 2026-10-21' \
    -H 'anthropic-beta: experimental-claude-tag-2026-10-21' \
    -H "Authorization: Bearer $ANTHROPIC_API_KEY"
```

The value is Slack's identifier, the one found in a workspace object's `slack.workspace_id`, and not the object's `id`. The `data` array then holds that single workspace, or comes back empty if it is not set up. One exception applies: a workspace of a Slack Enterprise Grid that the organization has connected returns 404 until it is set up.